**Watching only the server's output after startup**

To see when a self-hosted Claude Managed Agents server has begun listening, follow its log once `docker compose up --build -d` has started the containers. The signal is a line containing `msg="cma-server listening"`, and Ctrl+C stops the log display at that point. Readiness is checked separately afterward, at `/cma-server/readyz`. The log command needs the server's Compose service name, which is `cma-server`:

```bash
docker compose logs -f cma-server
```